**Code review: shutdown and paths in a Python `EnvironmentWorker`**

A developer on macOS submitted this always-on worker for self-hosted Claude Managed Agents sandboxes (beta), planning to end it by killing the process:

```python
async with AsyncAnthropic(auth_token=environment_key) as client:
    worker = EnvironmentWorker(
        client,
        environment_id=environment_id,
        environment_key=environment_key,
        workdir="~/workspace",
    )
    task = asyncio.create_task(worker.run())
    await task
```

**What is right.** `EnvironmentWorker` is imported from `anthropic.lib.environments`, and the two variables are read from `ANTHROPIC_ENVIRONMENT_KEY` and `ANTHROPIC_ENVIRONMENT_ID`. Passing the environment key as `auth_token` is the correct way to authenticate the client. Placing the directory under home also makes sense, since the read-only root volume on macOS prevents `mkdir` from creating `/workspace`.

**Change 1: the path.** The SDK does not expand a tilde, so `"~/workspace"` will not resolve to the home directory. Run `echo ~/workspace` and put the full path it prints into `workdir`.

**Change 2: shutdown.** A killed process cannot stop its in-flight work item or upload changed memory files. Canceling the task allows both before exit. Import `signal` and `contextlib`, and replace the bare `await task` with:

```python
    loop = asyncio.get_running_loop()
    for signum in (signal.SIGINT, signal.SIGTERM):
        loop.add_signal_handler(signum, task.cancel)
    with contextlib.suppress(asyncio.CancelledError):
        await task
```

**A remark on memory.** Using the SDK here has a side benefit if the agent relies on memory stores. The Python worker, like the TypeScript and Go workers, offers configurable sync. The `ant` CLI worker supports memory stores as well, but with the default sync settings.